# Review of a draft team runbook for Code Review

A team drafted these notes on Code Review, Claude Code's pull request reviewer:

```text
1. If a review looks stuck, comment @claude review again.
2. A 👀 reaction on your comment means the review is on its way.
3. "failed", "timed out" and "declined" all mean the review crashed.
4. "no policy rule uses it" means this PR can't be reviewed.
```

**Line 1** skips the diagnostic step. Begin with the **Claude Code Review** check run, whose title shows how far the review got. When it reads **Code review queued...** or **Code review in progress...**, the review is waiting or running, and the instruction should be to wait for a new title. Commenting `@claude review` is the right first move when no check run exists at all, since that means no review started.

**Line 2** is wrong. The reaction confirms nothing about a review. Tell readers to look for a check run with the queued or in-progress title.

**Line 3** merges two situations. **Code review failed** and **Code review timed out** report a review that didn't finish. **Code review declined** reports one that didn't run, and the next step is to read the check run's summary for mention of a budget or a spend limit.

**Line 4** overstates the effect. **Code review not run: no policy rule uses it** means the repository has a Claude Approvals policy file that requests no review for this pull request, which stopped the automatic review. Commenting `@claude review` still gets one. Automatic reviews return when Code Review is named in a policy rule that has a `verdict` and matches the files the pull request changes.